**Q: Claude Managed Agents, PHP SDK. Code for skipping duplicate events after a reconnect?**

Use an array keyed by event ID. Fill it from the session's history, then consult it while reading the live stream. This works with PHP SDK 1.0.0+ through the beta session APIs:

```php
$streamingClient = new GuzzleHttp\Client(['stream' => true]);
$stream = $client->beta->sessions->events->streamStream(
    $session->id,
    requestOptions: ['transporter' => $streamingClient],
);

$seenEventIds = [];
foreach ($client->beta->sessions->events->list($session->id)->pagingEachItem() as $event) {
    $seenEventIds[$event->id] = true;
}

foreach ($stream as $event) {
    if (isset($seenEventIds[$event->id])) {
        continue;
    }
    $seenEventIds[$event->id] = true;
    // handle the event, and break when the session is done
}
$stream->close();
```

The first loop marks everything already recorded for the session. In the second, `isset()` catches repeats and `continue` passes over them. A new event gets its ID marked as seen and is then handled.